**My understanding is that the Airmail MCP server lets Claude list my aliases but has nothing for adding or removing them. Correct?**

That's mistaken. The Airmail MCP server, which connects Claude to the Airmail email client for macOS, provides four tools for aliases, and listing is only one of them. The Airmail page in the Claude marketplace names them as follows:

```
list_aliases
create_alias
update_alias
delete_alias
```

Adding is covered by `create_alias` and removing by `delete_alias`, while `update_alias` is the tool named for changing an existing one. Only the listing tool uses the plural form in its name, and the other three use the singular `alias`.